More than 3.5 million people in Arizona, California, Colorado, Nebraska, Nevada and Wyoming are served by a nonprofit health system that employs more than 55,000 people. Its operations span 33 acute-care hospitals and 400 clinics, along with a health plan that has 1.2 million members. That organization is Banner Health, which Anthropic's case study describes as among the largest nonprofit health systems in the United States.